**Tokenless requests with no domain entry to blame (Claude Tag)**

Sometimes a request from Claude reaches your gateway or API without a token even though none of your allowed domain entries covers that host. This happens in Claude Tag when two conditions hold together: the channel's environment allows the host, and the federated connection doesn't cover that particular request. To see what the connection covers, review its **Allowed hosts**, **Methods**, and **Path prefixes**.